**Do I need a separate token budget for each Fable and Mythos version we route to?**

*Our router picks between Claude Fable 5.1 and Claude Mythos 5.2, and I assumed every release splits text into tokens its own way.*

One measurement covers both. Six models use the tokenizer that arrived with Claude Opus 4.7: Claude Fable 5.2, Claude Mythos 5.2, Claude Fable 5.1, Claude Mythos 5.1, Claude Fable 5 and Claude Mythos 5. A given prompt produces the same token count on every one of them.

The boundary to watch is Claude Opus 4.7 itself. Compared with models released before it, these six count roughly 30 percent higher for the same prompt, with the exact figure depending on content. Counts taken on those older models don't carry over.